Inserting icons, illustrations, elements and emojis from Streamline, as PNG or SVG images, is the purpose of a plugin in the Claude marketplace on claude.com. Streamline makes that plugin itself, and it is named Streamline Icons. Its marketplace listing is marked "Anthropic verified".